"Please continue" has now been sent four times to the agent drafting clues for a crossword publisher's holiday collection. The run stopped two-thirds of the way through when it hit the spending limit that the developer set, and the nudges change nothing.

A Claude Managed Agents session (a single run of an agent) that reaches its budget pauses with `budget_reached`. Sessions normally take events while `running` or `idle` and process them in order, but this pause is an exception: the session accepts only settle events, so another message will not get it moving.

To resume the work, change the session's budget or remove it. When choosing a new figure, note that a budget's amount is given in cents, so "500" means $5. The retry loop that resends the message should be replaced with a branch that detects `budget_reached` and makes that decision.